Two colleagues at a museum are planning a collections assistant that answers with Claude on Google Cloud's Vertex AI. The curator wants visitors' loose questions, such as "old tools for working cloth", to find the right records. The registrar wants an accession number to find exactly that object. They argue over which kind of search to build.

Each of them is describing one half of a hybrid search for retrieval-augmented generation (RAG), where retrieved text supplies the material for answers. Anthropic's Claude with Google Cloud's Vertex AI course distinguishes them this way. Semantic search uses embeddings and vector databases for meaning-based matching, which suits the curator's questions. Lexical search uses classic text search for exact term matching, which suits the registrar's numbers; BM25 is a popular algorithm for it. The hybrid approach runs both in parallel and merges the results.